The Usage and Cost Analytics API on Claude Platform (beta header `analytics-usage-cost-2026-08-24`) has no fixed date that marks a month as final. Usage and cost can change later under the API's data freshness rules. A month can be incomplete even if its rows add up and `data_refreshed_at` (Java and PHP: `dataRefreshedAt`; C# and Go: `DataRefreshedAt`), the timestamp returned beside `data` in each response, is after the month's end.